**Q: This is driving me a bit nuts. Claude Code talks to Amazon Bedrock perfectly from my terminal, but the VS Code extension can't find credentials. Same laptop, same account! Shouldn't it just pick them up?**

Not necessarily. When cloud provider credentials work in the terminal but fail in the Claude Code extension for VS Code or JetBrains, the IDE process likely didn't inherit your shell environment, so the variables you exported aren't visible to it. This applies to Amazon Bedrock, Google Cloud's Agent Platform and Microsoft Foundry alike.

Either of two fixes works:

- Set the provider's environment variables in the IDE's own settings.
- Launch the IDE from a terminal where those variables are already exported.